**Does zero data retention cover Managed Agents sessions that have async tools turned on?**

In general, it doesn't. Async tools in Claude Managed Agents, the beta feature that lets an agent continue while its tool calls run, are not eligible for zero data retention (ZDR). One exception exists: self-hosted Managed Agents under Legacy ZDR.

Both parts of that exception matter. It names self-hosted Managed Agents, and it names Legacy ZDR, so self-hosting alone doesn't match it. Outside that case, treat the feature as not eligible. Keep in mind how sessions work, too: a Managed Agents session is a stateful resource, and its transcript persists until you delete it.